When his laptop died, Omar lost the local copy of a capability he had uploaded to Claude Platform for a museum's exhibit-label workflow. He wants the contents of one specific revision back, but `client.skills.versions` shows him nothing that fetches them.

The method he needs is in the beta namespace of the Anthropic TypeScript SDK. `client.beta.skills.versions.download(version, { ...params })` downloads a skill version's content by calling GET /v1/skills/{skill_id}/versions/{version}/content, and it returns a `Response`.

```ts
const response = await client.beta.skills.versions.download(version, { ...params });
```

The non-beta `client.skills.versions` has `create`, `retrieve`, `list` and `delete` but no download method, which explains why Omar found nothing there. The first argument to `download` is the version, not the skill's ID.